Hana, a novelist on Claude Ultra, prepaid for extra use ahead of a heavy revision, then finished early with most of the balance untouched. She wonders whether she can simply ask for the money back.

Changing her mind doesn't qualify. She bought usage credits, the pay-as-you-go balance for Pro, Max and Ultra plans, and these purchases are non-refundable unless local law requires a refund or fraud is involved. The only other refunds cover credits bought directly from Anthropic when an account upgrades to Team in place, moves to an organization, closes with Start fresh, or closes at a domain claim deadline. None applies to Hana, so she can keep the balance for later work on an active paid plan and check its expiration dates on the Usage page in Settings.